Files API availability spans four platforms, and its status is stable on each: the Claude API, Claude Platform on AWS, Claude Models on Google Cloud (Anthropic managed), and Microsoft Foundry (hosted on Anthropic). The feature lets a developer upload a file once and reference it by `file_id` in later requests to Claude.